Getting from a fresh checkout to a running finance assistant chat takes two checks and then three commands. You confirm that `node --version` shows Node 22 or later, and then that Anthropic credentials are in place. After that, `npm install` is run in the project directory (the npm workspace root), `ant apply --yes agents environments` provisions the resources, and `npm run dev` starts the app. This five-step order belongs to copilot-kit-ag-ui, the Claude Managed Agents and CopilotKit quickstart in the anthropics/claude-quickstarts repository.